## Design note: what Claude Code sends after a Claude apps gateway sign-in

The Claude apps gateway is Anthropic's self-hosted gateway. It speaks the Anthropic Messages format, yet it can route requests to any upstream provider. Claude Code accounts for this when a developer signs in: it sends only the `anthropic-beta` values and model-capability assumptions that Amazon Bedrock and Google Cloud's Agent Platform also accept.

**Model IDs.** Requests carry Anthropic IDs by default. The exception is a model that the gateway lists only by its provider's ID, in which case Claude Code uses that ID. Versions before v2.1.354 sent Anthropic IDs.

**Unrecognized models.** For a model ID Claude Code doesn't know, such as a gateway alias, the request fields match those of the Amazon Bedrock or Agent Platform format. Thinking uses a fixed budget instead of adaptive reasoning, and effort and context management fields are left out. Mid-conversation system messages continue to be sent.

**One-hour prompt cache.** A developer who opts in to the one-hour TTL gets it requested through the `ttl` field in `cache_control`, without any beta value. The Bedrock and Agent Platform formats do the same. A plain Anthropic Messages connection differs, adding an `extended-cache-ttl` value in `anthropic-beta` that its gateway must forward.

**Background tasks.** Work such as session titles goes to a Haiku model where possible, unless `ANTHROPIC_DEFAULT_HAIKU_MODEL` pins one. Haiku 4.5 is the first choice, provided the gateway offers it and the `availableModels` and `deniedModels` settings permit it. The newest Haiku that is both offered and permitted is second, and the main model is used when no Haiku qualifies. Versions v2.1.295 through v2.1.353 chose Haiku 4.5 or else the main model.